Before adding a new tool to a Claude-based warehouse inventory assistant, a developer needs test questions that resemble what floor managers really ask. His first idea is to have a model make some up.

An eval is a set of inputs, a way to run the app on them and a way to grade the outputs. The `/claude-api build-eval` workflow ranks the places where eval inputs can come from:

1. Production transcripts or logs, the highest-fidelity source.
2. Bug reports, support tickets or "this went wrong" examples.
3. Examples hand-written by the developer.
4. Inputs synthesized from the codebase, the lowest-fidelity source.

The rule is to work down the list and use the first source that is available and that the app's owner is comfortable using. Made-up questions come last, so the developer starts by checking for logged conversations. The question of sources applies whether or not test cases already exist.